**Why a `claude -p` review says it would cover every file**

A refusal in `claude -p` warning that the review would span every file, and recommending an interactive session, can come from a branch with no history in common with its base, or from a repository lacking a base branch. Without a point of comparison, Claude Code's cloud review widens to all tracked files, which takes a full clone and stays under the normal size limits. Two actions launch it: approving the launch dialog, or running `claude ultrareview` yourself. This is the no-merge-base fallback of ultrareview (`/code-review ultra`), a research preview feature.